**What every installation of the regulatory-legal plugin can pull**

Free feeds come with every installation of the regulatory-legal plugin in Anthropic's claude-for-legal repository: the Federal Register API and RSS taken directly from regulators are always on. Anything beyond that adds to this base and is skipped when it is not configured. The additions are paid feeds, namely the CourtListener MCP and a paid regulatory feed MCP, and manual entry of pasted material. The `reg-feed-watcher` skill numbers these Tier 1 (free), Tier 2 (paid) and Tier 3 (manual).